**Compliance API directory endpoints: typical jobs and key reach**

The Claude Compliance API's directory endpoints list organizations, users, roles, and groups, and they typically serve three jobs: seeding eDiscovery user lists, building reporting dashboards, and reconciling group membership against an external system of record. Their credential is a Compliance Access Key. When that key covers the parent organization, it returns data from every linked organization underneath, so one key reaches the entire tree.